**Q: Our mod is marked `requiredByOrganization`. That's enough for `hipaa-default` to treat its calls as the organization's, isn't it?**

A: No, that mark alone does not count. Under Claude Code's `hipaa-default` mod, a mod's `$.mcp.call`, `$.tool.call`, `$.agent.spawn` or `$.ui.ask` passes as the organization's when managed settings seated the mod in `prepend` or `append`, or when its delivered copy proves, and the call must be as the mod made it. A seat that comes from a person's own settings does not count either. Two kinds of call are refused even for such a mod: a call that a hook rewrote, and a call that a script or a `Monitor` watch makes for the mod.